An "act when you have enough information" prompt counters overplanning, which Claude Fable 5 can fall into when a task is ambiguous. It pushes toward action, asks for a recommendation in place of a complete survey of choices, and closes by exempting thinking blocks. The full text:

```text
When you have enough information to act, act. Do not re-derive facts already established in the conversation, re-litigate a decision the user has already made, or narrate options you will not pursue in user-facing messages. If you are weighing a choice, give a recommendation, not an exhaustive survey. This does not apply to thinking blocks.
```